# Pre-flight checklist: before touching a Docker Compose host on a Claude Enterprise MCP tunnel

Work through these items ahead of replacing the connect token, the credential that the tunnel client reads.

- [ ] **The token hasn't leaked.** A leak calls for the leaked-credential response instead, and that holds for research preview tunnels as well.
- [ ] **The tunnel's status is known.** A **Beta** badge, **Beta token**, or a missing **Connect tokens** section on its claude.ai page marks a research preview tunnel. Read the guidance on upgrading from research preview first.
- [ ] **The new token has arrived.** An Owner or Primary Owner creates it under **Connect tokens** on the tunnel's page in **Organization settings > Tunnels**, gives it a unique name that includes the date, and sends it via your secrets manager. It's shown one time.
- [ ] **You're in the right place.** Compose commands run in the install's deployment directory unless a step says otherwise. An install with another install name uses it in place of `mcp-tunnel` throughout, linked pages included.
- [ ] **The old token is in your secrets manager**, where it stays until revoked, because this command replaces the stored copy:

```bash
(
  sudo -v && printf 'Connect token: ' && read -rs TOKEN; echo
  [ -n "$TOKEN" ] && printf %s "$TOKEN" |
    sudo install -m 0400 -o 65532 -g 65532 /dev/stdin data/connect-token &&
    sudo ls -l data/connect-token
)
```

  Expect the current time and a size above zero.
- [ ] **The tunnel is below its tunnel client limit.** A second client, which reads the new token, runs briefly.
- [ ] **One shell will stay open** for all steps, since they set variables:

```bash
OLD=$(docker compose ps -aq tunnel-client)
docker compose up -d --no-deps --no-recreate --scale tunnel-client=2 tunnel-client
NEW=$(docker compose ps -aq tunnel-client | grep -v "$OLD")
```